**Editing slides, revising a letter, analyzing a workbook**

Three common office jobs each have a matching pre-built Agent Skill in the Claude API, that is, ready-made expertise from Anthropic that extends Claude. Analyzing a sales spreadsheet, or producing a new one, falls to the Excel Skill, `xlsx`. Drafting or revising a letter in Word format calls for `docx`. For a training deck that must be created or changed, the PowerPoint Skill applies, and its identifier is `pptx`.